**Q: Where do I start with Claude user profiles? Is there a quick way from the terminal?**

There are two starting points. One is Anthropic's user profiles guide. The other is Claude Code: update to the latest version, then run this command inside it:

```
/claude-api user-profiles
```

For context, user profiles are opaque identifiers that a platform building on Claude assigns to each of its end customers and includes with every request made for them. If you plan to use profiles through AWS, Google Cloud or Microsoft Foundry, read the guidance titled "Use user profiles on a cloud platform" before creating your first profile, because setup there differs.